**Subagent on a cheaper model or just swapping the model for a few turns: why do people prefer the first on the Claude API?**

The prompt cache is the reason. Switching models mid-session invalidates it, so an agent that drops to a cheaper model for a few turns loses its cached prefix. A subagent, which is a separate agent spawned to handle one sub-task, avoids that. It runs on the cheaper model while the main loop stays on a single model throughout, keeping its cache valid. Suppose the main agent needs a batch of file names sorted into categories: spawn a subagent for the sorting and leave the main conversation's model alone. If you build on Managed Agents, the subagent is an entry in the `multiagent` roster.